**No need to babysit login tokens**

An IT administrator named Ingrid is rolling out Claude Code to a small design agency. Expecting logins to hosted tools to expire, she has started drafting a reminder telling staff to save their tokens somewhere and renew them by hand.

She can drop the draft. When someone signs in with OAuth to a remote MCP server (an external tool connected over the Model Context Protocol), Claude Code stores the authentication tokens securely and refreshes them automatically. Staff run `/mcp`, log in through the browser, and carry on.

If a server rejects a stored token with `401 Unauthorized` and the stored login has a refresh token, Claude Code refreshes it and retries the request. Should the server reject that attempt too, `/mcp` shows that it needs authentication, and the person selects the server there and signs in from its menu.